**I used `end-run <session-id> --all` on our self-hosted Claude Managed Agents server, so that session is done with workflows for good, correct?**

Not yet. That `cma-server sched` command ends the session's workflow runs, the background executions of agent-written scripts in dynamic workflows (beta). It doesn't stop the session's agent from starting another run afterward.

To keep a new run from starting in that session, archive the session. Order matters here: save any files that you need first, and archive the session after that. The runs you already ended can't be resumed.